**What triggers mail from risk detection?**

*Setting up inbox rules for self-hosted Claude Managed Agents and trying to predict what will land there.*

Two events, provided that email is set up on the server. One is a daily check finding new **High risk** sessions. The other is risk detection pausing an agent.

Some flagged sessions produce no mail. **Medium risk** sessions get a flag without an email, and a session that an administrator has dismissed (had its flag removed with **Dismiss session**) isn't emailed either. A quiet inbox can therefore coexist with Medium risk flags that still need a look.